**Q: I want to give a running Managed Agents session one more tool. I figure I can send an update with just the new tool and it gets added to the list, yes?**

No. A mid-session agent configuration update (`BetaManagedAgentsSessionAgentUpdate`) in the beta Sessions API is a full replacement: the array you provide becomes the new value. Sending only the new tool would leave the session with only that tool.

To preserve the existing entries, GET the session, modify the array, and POST it back:

```
GET  /v1/sessions/{session_id}
POST /v1/sessions/{session_id}
```

Only two fields can be changed this way, `tools` and `mcp_servers`, and the replacement rule applies to both.